The `WorktreeCreate` hook in Claude Code gained support for `type: "http"` in version 2.1.84 (March 26, 2026). An HTTP hook of this kind reports the path of the worktree it created through `hookSpecificOutput.worktreePath` in its response JSON, as in this example with a placeholder path:

```json
{
  "hookSpecificOutput": {
    "worktreePath": "/path/to/worktree"
  }
}
```